**Q: My Zoom Virtual Agent embed broke. Does the Zoom plugin for Claude have a quick checklist, or any supporting files worth reading?**

Start with `RUNBOOK.md`, which the `build-zoom-virtual-agent` skill describes as a "5-minute preflight and debugging checklist." The skill is part of the partner-built Zoom plugin in the GitHub repository anthropics/knowledge-work-plugins. Its quick links list six more files:

- `concepts/architecture-and-lifecycle.md`, on architecture and lifecycle.
- `scenarios/high-level-scenarios.md`, on high-level scenarios.
- `references/versioning-and-drift.md`, on versioning and drift.
- `references/samples-validation.md`, on samples validation.
- `references/environment-variables.md`, on environment variables.
- `troubleshooting/common-drift-and-breaks.md`, on common drift and breaks.

The last of these is the one in the troubleshooting folder.